`Handler.Create()` and `Handlers` together are the route to request logging in the Anthropic C# SDK. The first builds a middleware, and in this case you write the middleware to record the requests sent to the Claude API. The second is where that middleware is set, which happens when you create the client. This takes custom code because the SDK has no logging option of its own.